`/custom-theme` is the command in Anthropic's Theme examples plugin for Claude Code desktop that shows a card with every theme and a preview button. `/custom-theme list` names all twenty themes. Both group the themes under the kind of window, light or dark, that each is made for. The card has keyboard limits: with the keyboard alone, Escape does not put it away. Its close button does, and so does choosing a theme on it, but closing the card does not return focus to the prompt field.